**Saved logins for Claude's browser tasks**

Saved logins for Claude's browser tasks is a beta feature that Anthropic announced in the Claude changelog on Dec 18, 2026. The entry lists the product as Claude and the account type as Individual. A user saves a login for a site one time, and when a later browser task returns to that site, Claude's cloud browser can sign in on the user's behalf. The changelog illustrates the feature with a chat request to reorder from a site, followed by a card asking to let Claude sign in with a saved login.